**I've spent ages setting up my Claude account just how I like it. I assume Claude Duet picks all that up and I don't start from zero?**

Your assumption is correct. Claude Duet, Anthropic's standalone app for a proactive work agent, uses four things that already exist in your Claude account: your memory, your skills, your plugins, and your connected apps. Because it draws on them, Claude Duet has context on your work from the first message you send. An app that you previously connected to your Claude account, for instance, is among the things Claude Duet uses, and the same holds for skills and plugins already in the account.